**Q: My Zoom app is account-level right now. That's the type I publish to the Zoom App Marketplace, correct?**

No. According to the Marketplace Publishing & ISV Guide in the partner-built Zoom plugin for Claude (repository `anthropics/knowledge-work-plugins`), publishing on the Marketplace means creating a Public app, and an account-level app is Private.

The guide lists three app types. An Account-level (Private) app is visible only to your own organization and is meant for internal tools. A User-managed (Public) app is for individual users and suits user-facing apps. An Admin-managed (Public) app is installed by organization admins and suits enterprise tools. The two Public types, User-managed and Admin-managed, are the ones that fit Marketplace publishing.